A redirect from an MCP server URL to a different host is handled differently by local clients and by claude.ai. MCP Inspector and the Claude Code CLI fail fast on the redirect, so the misconfiguration is visible immediately. claude.ai follows the redirect and drops the `Authorization` header, and the failure surfaces later as an authorization error. This difference explains the common report "works in MCP Inspector or Claude Code CLI but not claude.ai."